**Q: How do I know whether a fallback model answered my Claude beta Messages API request?**

Check `usage.iterations` for a `BetaFallbackMessageIterationUsage` entry. Its presence signals that a fallback model served the response. The entry reports token usage for the fallback-model attempt of a server-side fallback request.

It is the terminal entry of a fallback-served turn. When a fallback hop's output is the returned message, the entry for the iteration that completed it carries this type in place of `message`. Other iterations in the same turn keep the ordinary type: a declined hop produces `message` entries, and so do the serving hop's earlier tool-loop iterations. Seeing `message` entries in the list therefore does not rule out a fallback.